`event.id` on an `agent.custom_tool_use` event is a session event ID in Claude Managed Agents, with a form like `sevt_abc123`. It ties the client's replies to that particular custom tool call. The field that receives it depends on the reply: `custom_tool_use_id` on a `user.custom_tool_result`, and `tool_use_id` on a `user.tool_confirmation`. These are the two event shapes in the TypeScript SDK (beta namespace):

```typescript
{ type: "user.tool_confirmation", tool_use_id: event.id, result: "allow" }

{
  type: "user.custom_tool_result",
  custom_tool_use_id: event.id,
  content: [{ type: "text", text: "All 42 tests passed." }],
}
```